`AbortController` is what connects process signals to the TypeScript `EnvironmentWorker` in a self-hosted Claude Managed Agents setup. Its signal goes into the worker's `signal` option, and handlers for SIGTERM and SIGINT trigger the abort that ends the always-on `.run()` loop.

```typescript
const ctrl = new AbortController();
process.once("SIGTERM", () => ctrl.abort());
process.once("SIGINT", () => ctrl.abort());

await new EnvironmentWorker({
  client,
  environmentId,
  environmentKey,
  workdir: "/workspace",
  signal: ctrl.signal
}).run();
```

The `ant` CLI worker has this handling built in: `ant beta:worker poll` drains in-flight work on either signal and then exits cleanly.